**An analyst with thirty reports and one conversation**

Kwame has thirty monthly sales reports, one of them a 120MB PDF, and wants Claude to compare them. He worries that the big file is too heavy and plans to compress it first.

For uploads to a Claude chat, size is unlikely to be his obstacle: each file can be as large as 500MB. The count is what constrains him, because a single chat holds up to 20 files. He can choose the twenty most relevant reports or spread the work over two chats.

One exception could still affect the large PDF. When an Enterprise organization checks file uploads, the per-file limit may be 30MB or lower. If Kwame works in such an organization, the 120MB report may be over his limit and need dividing into smaller parts.